**Q: I administer a Slack channel with scheduled Claude Tag routines. They stay on the connectors I attached even now that members can bring their own, correct?**

Correct. Anthropic's September 24, 2026 changelog entry for Claude Tag (beta) states that scheduled routines keep using the connectors an admin attached to the channel. The feature announced that day lets Claude Tag use a member's own connectors, such as their calendar, drive, or CRM accounts, for a request that the member makes in a Slack channel. That addition does not switch scheduled routines over to anyone's personal connectors, so your routines continue to run on the admin-attached ones.